**Getting payroll into the books**

Grace owns a plumbing company. She submitted payroll this morning after changing one technician's hours at the last step, and now she wants her accounts to reflect it.

Once the owner has submitted the run, the payroll-prep skill in Anthropic's small-business plugin has Claude post a journal entry to the ledger. The entry covers gross wages, employer taxes and any labor allocated to jobs. Claude confirms that the amounts match what actually ran, since that differs from what was proposed whenever the owner edits something at the last step, as Grace did.

The skill also says, "Test the capability, not the logo." If the connected ledger's connector has no journal-write path, it cannot take the post. Claude then says so in one line and hands the balanced entry to the owner or bookkeeper to key in, which the skill counts as a complete outcome.